Hana, a data engineer, has twice come back from an evening out to find that Claude Code lacked something halfway through a long job. She responded by rewording her prompts, which didn't supply the missing pieces.

On a short task she would spot a missing file or tool at once. On a long one, Claude works for hours with only what it can reach. So before leaving, Hana should list what Claude will need and check where each item lives: pushed code, unpushed commits, MCP servers saved in `~/.claude.json`, an interactive sign-in such as AWS SSO.

That list guides her choice. Items found only on her machine point to Remote Control, which runs locally and needs the computer left on. If everything is in GitHub, a cloud session, running in a cloud VM, can do it. The same check applies to any work she gives Claude and won't be watching.